**Question (terse):** `get_ticket` returns customer-written text. Should Claude be told who wrote it, and where? Messages API, async tools.

**Answer:** Yes, inside the same result. Have your code state where third-party text came from in the `tool_result` that passes it on. In Python:

```python
def label_ticket(body):
    return "The text below is a support ticket written by an outside customer.\n\n" + body
```

For mail, the note would say that the text is the body of an email from an outside sender. Async tools answer slow calls with `status: "running"` and send results later, and meanwhile outside text can look like a pending result. The label reduces that prompt injection risk without eliminating it, so risky steps still need checks in your code.